The check-in that ends step 4 of Anthropic's single-agent-loop-kit skill, the step that turns a subagent handoff into a tool, follows the layout in `SKILL.md` and has three parts: Found, Recommend and Need. Found contains the comparison table, every task that changed along with its cause from the trace, and anything that was skipped. It also includes any task whose route changed and what was edited in the main agent's prompt.